**We're on GitLab. How do I find the background Claude Code session that belongs to a particular merge request?**

Open agent view with `claude agents` (the feature is in research preview) and paste the merge request's URL into the dispatch input, the field at the bottom where you describe new tasks. Claude Code v2.1.233 made that paste select the session linked to the merge request. Before that release, a pasted merge request URL matched a session only when the session's first prompt contained the URL.

You can also scan the row labels. Version 2.1.233 changed the label for a session linked to a GitLab merge request to GitLab's own reference syntax, such as `!1234`. Earlier releases rendered it as `#1234`.